# Troubleshooting Okta SSO for Claude

These entries cover single sign-on (SSO) to Claude through an Okta SAML app on Team plans, Enterprise plans, and Console organizations.

## People were provisioned but can't log in

*Applies to:* organizations using SCIM provisioning, in which Okta automatically creates assigned people in Claude (Enterprise plans and eligible Console organizations only).

*Common cause:* SCIM and SAML draw the email address from different Okta fields, typically `user.login` for SCIM and `user.email` for SAML. The two must use the same field.

*Fix:* In the Okta app, open **Attribute Mappings → To App** and confirm that the email attribute maps to `user.email`, matching the SAML assertion.

## Users aren't receiving their mapped role

*Applies to:* JIT (just-in-time) or SCIM provisioning with **Enable group mappings** turned on.

*Cause to check:* the Okta SAML app has no Group Attribute Statement named "groups". Sign-ins then reach Claude without group information, so no mapped role can be assigned.

*Fix:* Add the "groups" statement. Its filter has to include every Okta group that is mapped to a Claude role or seat type.

## A user was removed from the organization after logging in

*Applies to:* JIT provisioning with group mappings.

*Cause to check:* the sign-in included no mapped group. Under JIT with group mappings, such a user is removed from the organization at their next login. A missing "groups" Group Attribute Statement produces this result.

*Fix:* Add the statement as described above and confirm that its filter covers all mapped groups.

## The problem persists

Contact the Claude Support team. Include your organization's domain and a screenshot of your Okta SAML configuration.